**Ashu Singhal on Benchling and Claude: four annotated quotations**

Ashu Singhal co-founded Benchling, a biotech R&D platform that uses Claude in Amazon Bedrock. These remarks appear in Anthropic's case study on the company.

1. "Up to 25% of scientists' time is spent on capturing and aggregating data." The figure is an upper bound and is Singhal's own claim. The case study names the chores behind it: hand transcription of results, spreadsheet aggregation and line-by-line checking of analyses, still done at universities and biopharma companies.

2. "Almost always in these external study data transcription processes there's some data error that happens." The remark concerns Data Entry Assistant, Benchling's Claude-powered tool for structuring study and instrument data. The case study credits automated transcription with significantly reducing such errors and helping stop mistakes from cascading through later research.

3. "It handled complex transformations that other models simply couldn't." The subject is Claude 3.7 Sonnet, which Singhal said could understand and extract data from complicated file formats when Benchling tested various models on complex scientific documents. In Benchling's domain-specific benchmarks, built on real scientific data and workflows, Claude 3.7 Sonnet consistently outperformed other models in accuracy, flexibility and comprehension of scientific content, according to the case study.

4. "These are some of the hardest reasoning problems out there—and solving them will define the next generation of AI." Singhal was speaking of scientific use cases. Benchling envisions, with Anthropic and AWS, AI systems that design experiments, guide data collection and optimize protocols in real time, amplifying scientists rather than replacing them.